A session ID identifies a Claude Managed Agents session on Amazon Bedrock uniquely, but a label that people can read is set separately. The beta create-session request, `POST /anthropic/v1/sessions`, has room for such a label as long as it stays within 500 characters. Providing one is optional, and null is accepted. The body parameter that carries the label is `title`:

```json
"title": "Dependency upgrade run"
```